An esports team's operations assistant pulls its match-statistics and travel functions from two MCP servers through the MCP connector. The definitions crowd the context window, but the developer has no per-function entries in the request on which to set an on-demand flag.

The Claude API's tool search tool fits: it lets a supported model such as `claude-fable-5-1` discover tools and load only those it needs, and `defer_loading` marks which tools wait for discovery. For tools that arrive through the MCP connector, `defer_loading` is not set on individual tool definitions. It goes on the `mcp_toolset` entry, at one of two levels. Placed in `default_config`, a single setting covers the whole server. Placed in `configs`, it applies per tool.

The team can defer the entire travel server through `default_config` and use `configs` on the statistics server to decide tool by tool. The search tool itself stays non-deferred.